A logistics company runs two agents against one internal tool gateway. One agent looks up shipments, and the other issues refunds. The gateway's developer wants the lookup agent to have less access than the refund agent, but the gateway cannot tell the callers apart.

On a self-hosted Claude Managed Agents server, agent identity solves this. The server can sign a short-lived JSON Web Token (JWT) that names an agent, and it sends that token along with the agent's MCP calls. The system on the other end, called the receiver, is an MCP server or a gateway. It checks the token against public keys that the company publishes. After that check, the gateway knows which agent is calling and can give each agent its own access, so refund tools can go to the refund agent alone.